After a colleague disables an encryption key, a transcript exporter behaves oddly: sessions still list fine, yet fetching their conversations fails. The organization runs Claude Enterprise with customer-managed encryption keys, and this split is expected in the Compliance API.

Transcripts of local sessions (those on users' machines) are encrypted under your customer-managed key and are normally returned as usual. While the key cannot be used, for example because it is disabled, revoked, or unreachable, `GET /v1/compliance/apps/sessions/local/{session_id}/messages` answers 503 Service Unavailable for the affected pages instead of content. Listing sessions and retrieving one session's metadata keep working.

Those messages are never reported as `not_captured`, so a key problem does not masquerade as missing capture. The exporter should mark the pages as pending rather than empty, and its operator should check whether the key is usable before fetching them again.